Which groups in an organization are most active? Anthropic's Claude changelog uses that question to illustrate a usage query that Claude can answer on the Enterprise plan. Questions can also concern spend, seats, adoption, skills, or connectors, the topics Anthropic lists for the feature. All of them are put to Claude through Analytics Chat.